Jobs too big for a single sitting accumulate overnight, between meetings and on the train, and Anthropic says people keep handing Claude larger ones. A laptop-bound tool halted such work as soon as its user walked away. That was Anthropic's stated reason for bringing Claude Cowork, previously confined to the laptop, to mobile and web in its July 7, 2026 launch.